A plant manager asks Claude to write up a rejected lot and, in the same sitting, to close an earlier report. In this session Claude has no way to publish or update the site's tracking page.

The `ncr-writeup` skill in Claude for Manufacturing relies on the `Artifact` and `ArtifactData` tools for the Quality Register, the page that lists nonconformance reports (NCRs) run through the plugin. When those tools are unavailable, the NCR itself is unaffected. The Quality page is offered in the conversation, showing this NCR only, with the statement "The Quality Register was not updated." That page could not read the other rows, so it prints no open count that it could not compute. The close request is not recorded, and the reply says so, because the skill never reports an NCR closed that was not written closed.